`ROLLUP_BREAKDOWN` is the `exportFormat` value of the Rollup Breakdown report in TRES Finance. According to the tres-report-create skill in the TRES Finance plugin for Claude Code, this report is triggered through the `transaction` GraphQL query and has one required extra parameter, which holds the rollup parent hashes to decompose:

```
identifier_In: [String]
```

If the parameter is left out, the report is empty.